Thin-file, unbanked, and credit-invisible individuals can be creditworthy yet often overlooked, says Conor Burke, a CTO whose company is working toward greater fairness for them in financial services. An Anthropic case study states that the company's AI tools lean less on traditional credit metrics and in that way widen access to financial products for underserved populations. The tools are built with Claude by Burke's company, Inscribe.